**Today and tomorrow at Gradial: a comparison of two working models**

Gradial runs an AI-native platform whose agents carry out enterprise marketing operations. In Anthropic's case study on Gradial's use of Claude Opus 4.7, co-founder Anish Chadalavada said that the company's broader direction is "toward more intelligent execution," and he contrasted how work ran at the time with how he expected it to run later.

| | Today, as Chadalavada described it | Tomorrow, as Chadalavada forecast it |
|---|---|---|
| The marketer's part | Assigns a job | Lays out the strategy and vision |
| The software's part | Gradial executes the job | Agents proactively execute the strategy, recommend optimizations and make improvements continuously |

The "today" column matches the workflow the case study describes. A marketer assigns a task, such as building a landing page from a Figma file or executing a content update from a Jira ticket, and Gradial's orchestration engine, the component that splits jobs and routes them to models, breaks it into subtasks. The "tomorrow" column is a prediction by a co-founder, not a report of something Gradial had delivered.

At the time of the case study, Gradial was widening Claude's role across its execution stack. The particular areas named were campaign execution, cross-channel content optimization and Generative Engine Optimization, which concerns web content that AI models reference as well as people.

Doug Tallmadge, Gradial's co-founder and CEO, gave his own view in the same case study of how model capability relates to automation: "The better the model's reasoning, the more complex the tasks we can automate."